"I know exactly what I want, but I wouldn't know which files to create first," says a high school music teacher who would like a web page where students log their practice time. Choosing tools, deciding how the parts connect and writing code are all outside her experience.

With Lovable, an app building platform powered by Claude and listed in the Claude Marketplace, her part is to describe what she wants to build in plain language. Lovable handles three things in return: the setup, the architecture (how the app's parts are organized) and the code. The listing presents this under the heading of starting to create instantly, and gives the reason for the division of labor: it lets the user focus on their vision. The teacher would write out her practice-log idea in ordinary sentences and leave those technical steps to Lovable.